Limiting who can reach the "key" for coded research data or samples calls for three details in a protocol: how access will be restricted, which security measures apply (a locked drawer and a password-protected database are given as examples), and the names or positions of the people who have access to the key. These suggested inclusions apply when data or samples will be coded, and they appear in Section 10.1.3, Confidentiality and Privacy, of the FDA protocol template in the clinical-trial-protocol skill in anthropics/healthcare.